**`enabled` and the Enable Claude Tag in this channel label**

`enabled` is the on/off switch among the settings of the Claude Tag API, which is in beta for Claude Enterprise organizations. It accepts a boolean, is spelled `Enabled` in the C# and Go SDKs, and appears in claude.ai as **Enable Claude Tag in this channel**.

```json
{"settings": {"enabled": false}}
```

The nearest level with a value decides: channel first, then workspace, then the organization's Slack defaults. With all three unset, the result is `true`.